**Q: Short checklist, please: what has to change before something like the Claude Agent SDK Simple Chat App goes to production?**

The demo names four considerations:

1. **Isolate the Agent SDK.** Move it into a separate container or service for better security isolation, since the agent has tools like Bash, file system operations and web requests.
2. **Add persistent storage.** Replace the in-memory `ChatStore` with a database, because all chats are currently lost on server restart.
3. **Sync transcripts.** Persist and restore the SDK's conversation transcripts so that Agent Sessions survive restarts. The SDK's internal multi-turn state must be synced with your storage.
4. **Add authentication.** Put user authentication and authorization in place, because anyone can currently access any chat.